Memory stores on Claude Managed Agents on Amazon Bedrock need an extra tool entry before an agent can use one. In the beta Anthropic Terraform provider, each entry in an agent's `tools` is keyed by its tool type, as this one is:

```hcl
{ agent_toolset_20260401 = {} }
```

Written in that form, the entry that enables a memory store on Amazon Bedrock is `{ memory_toolset_20261030 = {} }`.